Before planning a training session, a sales enablement manager wants to know whether his field reps use Claude on their phones. He had planned to send a survey, but the company is a Claude Enterprise organization, and its audit logs have two columns that help.

`client_platform` corresponds to mobile platforms and holds either iOS or Android. `user_agent` holds the User Agent header for the event, which details the program used to execute it. He can ask an Organization Owner or the Primary Owner for an export and tally the `client_platform` values.

Both columns have the type `str | None` and are filled only if the information is available. An empty value tells him only that no value was recorded for that event, so he should treat the tally as a partial picture.